**Add and Remove verbs slip past wildcard denies**

`AddTelemetryDestinationWorkspace` and `RemoveTelemetryDestinationWorkspace` begin with verbs that `aws-external-anthropic:Create*`, `Update*` and `Delete*` do not cover. On Claude Platform on AWS, denying those wildcards therefore leaves a principal's ability to add and remove destination workspaces intact. A complete write block for `/v1/organizations/telemetry_destinations` names all six of these actions in the deny:

```text
CreateAccountTelemetryDestination
UpdateAccountTelemetryDestination
DeleteAccountTelemetryDestination
TestAccountTelemetryDestination
AddTelemetryDestinationWorkspace
RemoveTelemetryDestinationWorkspace
```